`/v1/organizations/usage_report/claude_code` is the endpoint that serves the Claude Code Analytics Admin API. A call to it returns usage and productivity metrics for the people and API keys using Claude Code in an organization, aggregated by day. Because the data arrives programmatically, an organization can study developer productivity in its own tools and feed the numbers into dashboards it designs itself. The endpoint is part of the Admin API, so requests need Admin API credentials.